`stop_reason.type` on a `session.status_idle` event decides whether a Claude Managed Agents client leaves its stream loop. With the value `'requires_action'`, the client keeps reading. With any other value, it breaks out. A `session.status_terminated` event also ends the loop, and it needs no stop reason test. In TypeScript, with `stream` opened by `client.beta.sessions.events.stream(session.id)`:

```ts
for await (const event of stream) {
  if (event.type === 'session.status_terminated') break
  if (event.type === 'session.status_idle' && event.stop_reason.type !== 'requires_action') break
}
```